**Worked example: assigning Anthropic's finance agents to a month-end close**

Suppose an operations team at a financial firm lists four jobs for its month-end close and wants to match them to Anthropic's pre-built finance agent reference architectures, which are customizable templates for specific workflows.

*Job 1: work through the close checklist, prepare journal entries, and produce close reports.* All three tasks belong to Month-end closer.

*Job 2: reconcile the general ledger accounts.* General ledger reconciler handles this.

*Job 3: calculate net asset value.* General ledger reconciler covers this too, running net asset value calculations against the books of record.

*Job 4: check the valuations.* Valuation reviewer does so, testing them against comparables, against methodology, and against the firm's review standards.

Three templates therefore cover the four jobs, and all three come from the finance and operations group.

The team next decides where the roles run. One option is to run each as a plugin in Claude Cowork, Anthropic's desktop application for multi-step projects, and in the Microsoft 365 add-ins. This is desktop use with a human in the loop. The other option is Claude Managed Agents in the Claude Platform, Anthropic's suite of APIs for building and deploying cloud-hosted agents. Anthropic's guide for the financial industry gives a related case: a Valuation Reviewer agent handling month-end reconciliation across a multi-hour close on Managed Agents.

The review step stays under both options. The guide says analysts remain in the loop either way, so in this example they review the journal entries, close reports, reconciliations, and valuation checks, iterate on them, and approve them before anything moves downstream.